**The `org:admin` scope and service account roles (Claude API)**

`org:admin` is the OAuth scope that the beta Claude API endpoint `POST /v1/organizations/service_accounts` requires. For a service account, which is a named non-human workload identity targeted by federation rules, the scope has a limit: a token with `org:admin` can do only what the service account's roles allow. The org-level role is set through `organization_role`, whose values are `developer` (the default) and `admin`.